The example `REVIEW.md` in the AI-native SDLC playbook is a review policy for Claude's pull request reviews with four sections. They name the passes, define the Important severity, limit minor findings (nits) and list exclusions:

```markdown
# Review instructions
## Passes
Run three passes and tag each finding with its pass:
- Bugs: logic errors, broken edge cases, subtle regressions
- Security: injection risks, authentication gaps, PII in logs
- Compliance: the change matches spec.md, plan.md and our design principles
## What Important means here
Reserve Important for findings that would break behavior, leak data
or breach a policy. Style and naming are nits.
## Cap the nits
Report at most five nits per review; summarize the rest as a count.
## Do not report
Generated files under src/gen/ and anything CI already enforces.
```